**Planning memo: one search tool, a Java service and a Rust service**

**Background.** Two backends will offer Claude the same document search. Each call returns long excerpts, and a conversation typically continues for several more requests. We plan to mark those results with `cache_control`, because prompt caching is particularly useful for large tool outputs that subsequent API calls carry along.

**Java service.** This team adopts the SDK tool runner, which is in beta and handles the tool loop automatically. The work has three parts:

- Write a `SearchDocuments` input class, with `@JsonClassDescription` on the class and `@JsonPropertyDescription` on its `query` field.
- Bind it to a lambda using `BetaRunnableTool.of(SearchDocuments.class, input -> ...)`.
- Add it with `.addTool(searchDocuments)` to the `MessageCreateParams` handed to `client.beta().messages().toolRunner(...)`. The returned `BetaToolRunner` is iterated for `BetaMessage` objects.

The lambda must build its return value with `ofBlocks()` in place of `ofString()`, since the runner does not currently support `cache_control` on the outer `tool_result` block:

```java
return BetaToolResultBlockParam.Content.ofBlocks(List.of(
    BetaToolResultBlockParam.Content.Block.ofText(
        BetaTextBlockParam.builder()
            .text(excerpts)
            .cacheControl(BetaCacheControlEphemeral.builder().build())
            .build())));
```

The variable `excerpts` is the string that the search produced.

**Rust service.** None of the Java structure transfers, because the Rust SDK provides no tool runner. This team writes the manual tool-use loop: its code handles Claude's tool calls, runs the search, prepares the results and maintains the conversation. Any modification of a result happens inside that loop.

**Scheduling note.** The Rust estimate has to include the loop itself. The Java estimate covers only the input class, the lambda and the registration.